A travel-planning agent passes its eval with room to spare, and its Claude API usage shows that thinking and tool calls make up most of the spend. The developer is tempted to jump straight to the cheapest model available.

The steps have an order. Lower `effort` first. Then check whether a newer model exists in the same tier. After that, drop a model tier and re-sweep effort, meaning test the effort settings again on the new model.

Each move trades capability directly for cost, so step down one notch at a time and run the eval after every notch, reading pass rate and cost per task together. A step that saves money and gives back accuracy gets reverted. These tradeoffs come after free wins such as prompt caching have been applied.